# Worked example: picking up a Claude Code session in auto mode

This example follows a developer using Claude Code 2.1.281, the release of September 23, 2026. She worked in auto mode, in which a permission classifier reviews actions.

**Resuming.** She had closed her terminal the evening before, so the session came back in a new process. Version 2.1.281 had improved this case: the classifier could reuse the prompt cache from earlier instead of rewriting it.

**A denial.** Partway through the task, auto mode denied a command that Claude proposed. The release had improved the denial message so that Claude treats it as covering the outcome and not only the exact command. The denial thus applied to the result of that command, including when a second, differently worded command could have reached it.

**Running `/batch`.** Her project folder was not a git repository. It did have a WorktreeCreate hook that provided the agent worktrees, and 2.1.281 had extended `/batch` to run in that setup as well as inside a git repository. She typed:

```text
/batch
```

**Stopping a workflow run.** Later she opened `/workflows` to end a run that she no longer needed. She moved with PgDn and then j and k until the pointer sat on the right row, and pressed `x`, which stopped that run. The same release had given both `/workflows` and `/mcp` paging with PgUp/PgDn and Home/End, j/k and mouse input, and arrows that follow `select:previous`/`select:next` rebinds.